Vault lists and credential lists in Claude Managed Agents (beta) are paginated and sorted newest first. A vault is the collection of credentials associated with one end user, and the same ordering applies whether you list vaults or list credentials. The most recent records appear at the start, and older ones follow on later pages. Archived records are left out unless you pass `include_archived=true`.